**Letting the model try again after an auto mode denial**

After auto mode in Claude Code refuses a tool call, a hook can signal to the model that another attempt is permitted. The signal is the JSON output field `hookSpecificOutput.retry` set to `true`. It has an effect only if the classifier gave a verdict; otherwise Claude Code disregards the field, even though the hook still runs for that denial. The event to register this hook under is `PermissionDenied`.